The Claude pane in Claude for PowerPoint picks up earlier work by presentation. When it is opened in a presentation where it was used before, it reopens the most recent conversation for that presentation and shows a notice saying so. Selecting New chat starts a fresh one. In a copy of the presentation, or the same presentation under another name or folder, the pane offers that conversation instead, and selecting Continue reopens it.